**Clearing a Cowork project from view without losing files**

A finished project can be taken out of the Claude Cowork interface while the files and folders it used stay untouched on your computer. The project's metadata disappears from the UI yet still exists locally. The way to get this result is to archive the project, which changes what Cowork displays and leaves related local files and folders alone.